Two colleagues at a software consultancy edit the same Workspace's storage at almost the same moment. One request goes through, the other is refused, and the second colleague wants to know what moved underneath her.

The Claude API's beta External Storage feature, for buckets registered from an organization's own cloud account, reports this as `storage_changed_concurrently` with HTTP status 409. Another request changed the storage setting while hers was running, so hers left it as it is.

The details object, `BetaStorageChangedConcurrentlyErrorDetails`, has two members:

```
error_code: "storage_changed_concurrently"
field: string
```

In this object `field` names the storage setting that changed, whereas in errors such as `storage_not_attachable` it names the request field at fault. She should read the Workspace and, if she still wants the change, send the request again.